The `list` subcommand under `beta:agents:versions` in Anthropic's `ant` CLI returns the versions of one Claude Managed Agents agent (beta), selected with `--agent-id`. Adding `--transform '{version,created_at}'` trims each entry to those two fields, and `--format jsonl` prints the entries as JSON lines. In this example the variable `FIRST` holds an agent ID:

```sh
ant beta:agents:versions list --agent-id "$FIRST" --transform '{version,created_at}' --format jsonl
```